When an agent in Claude Managed Agents needs many agents working on a job and their outputs merged, it can write a program to coordinate them. That program is called a workflow. Executing the program once is called a workflow run. The beta feature that gives an agent the ability to author these programs and launch their runs is named dynamic workflows. The author of each workflow is the agent, which writes it for the work that you describe.